Message threads work on top of prompt caching on the Claude API and cut latency where a long conversation keeps growing and is uploaded again with every call. Three kinds of workload are a poor match for them. A task completed in one call is the first, code that rewrites the conversation history is the second, and a workload that needs context editing or compaction is the third.